### `MCP_TIMEOUT`

`MCP_TIMEOUT` is the environment variable to raise when a Model Context Protocol (MCP) server times out while starting in Claude Code. Its value is in milliseconds, not seconds. This example sets it to 120000 milliseconds, which is two minutes, when launching Claude Code from the shell:

```
MCP_TIMEOUT=120000 claude
```